A Kubernetes cluster or a single host: that choice determines how you deploy an MCP tunnel on Claude Platform (research preview). Pick Helm for the cluster and Docker Compose for the one host. Credential handling does not force the decision, since programmatic-access and manual flows are available with both. Until something inside your network is running and dialed in with the tunnel token, the tunnel shown in the Claude Console moves no traffic. That running software is called the tunnel stack.